"Server tool" is the Claude API term for a tool that Anthropic runs, with web search and web fetch as two examples. These tools have five mechanics in common. A call is recorded in a `server_tool_use` block. A long turn can stop with `pause_turn` and be continued. A single turn can mix server tools with client tools, which the developer's code runs. Zero Data Retention (ZDR) eligibility and domain filtering complete the list.